**Is the console available without extra configuration?**

Yes: a self-hosted Claude Managed Agents server serves the console on your server unless an operator says otherwise. One setting governs this, and it starts out as `true`. After an edit to it in the settings file, restart the servers and check that they started. The key is `console.serve`, and its environment variable is named `CMA_CONSOLE__SERVE`.